**Which newer Claude model suits your own work?**

The prompts and conversations a person cares about most make the right test material for picking a successor to a deprecated Claude model. Someone who mainly brainstorms with Claude, for instance, can give brainstorming prompts to several models and look at the responses next to each other. Anthropic describes this approach as testing different models and running side-by-side comparisons, with the aim of identifying the best alternative ahead of retirement.